The Jitter connector, listed in the Claude marketplace, brings Claude into a user's files on Jitter, a motion design platform. Its stated aim is to turn ideas and context into on-brand motion videos. The workflow has three steps: a prompt to Claude produces a real, editable animation, the user polishes that animation in Jitter's timeline, and the user then exports it.